An engineer at an e-commerce company runs an agent that migrates product catalogs overnight. Each morning she scrolls through its activity to check that it touched only what it was allowed to touch, and she gives up long before the end.

For Claude Managed Agents (beta), an offline reviewer can do this reading. It is an optional job that she runs herself, separate from the sessions it reviews. The job reads each session's events after they are written and has Claude go through them, because long sessions hold too many events for a person. The review flags behavior beyond what she granted the agent.

She does not have to design the job from nothing. The security review recipe in the Claude Cookbook has a review prompt, setup steps, and working code, at https://platform.claude.com/cookbook/managed-agents-cma-agent-security-review.